Subject Alternative Name and `ExtendedKeyUsage` differ in whether they are needed on a server certificate that you issue for a Claude Enterprise MCP tunnel. The Subject Alternative Name must cover the routes in one of two ways: a DNS name for each route's hostname, or the wildcard `*.<your-tunnel-domain>`, which covers all routes. The `ExtendedKeyUsage` rule applies only if that extension is present, and then the extension must include `serverAuth`.